**Collecting client tool calls across a resumed turn**

An application that looks only at the final response of a paused and resumed turn can miss tool calls, since earlier responses may contain them and the final one may have no `tool_use` block. Under the Claude API's Resumable Messages beta, gather the calls from all of the turn's responses, exclude skipped calls, and execute the rest once `stop_reason` equals `tool_use`. Each executed call gets exactly one `tool_result`, placed in a new `user` message. The follow-up request carries no token but still enables the feature:

```json
"resumption": {"type": "enabled"}
```